### Matching a failed TCP connection to its Claude Code message

A TCP connection to the API can break in several ways, and Claude Code words each common one differently, with the code in parentheses. A possible firewall or proxy block reads `Connection refused` with `ConnectionRefused`. An internet or DNS problem reads `Can't reach the API server` with `ENOTFOUND`. A connection or VPN routing problem reads `No internet route` with `EHOSTUNREACH`. A refused proxy tunnel reads `Couldn't connect through your proxy` with `ERR_PROXY_TUNNEL`, and `ECONNRESET` reads `Connection dropped`. You may also see `Request timed out. Check your internet connection and proxy settings` or `Unable to connect to API. Check your internet connection`.